**Q: Am I right that, in the Anthropic Terraform provider, `archived_at` on the `anthropic_workspace` data source comes back as null when the Workspace hasn't been archived? And what format are the dates and the color in?**

That's correct: `archived_at` is `null` if the Workspace is not archived. When the Workspace has been archived, the attribute holds an RFC 3339 datetime string indicating when that happened. Its companion `created_at` uses the same RFC 3339 datetime string format and records when the Workspace was created. As for the color, `display_color` is a String containing a hex color code, and it is the color that represents the Workspace in the Anthropic Console. All three attributes are read-only on the `anthropic_workspace` data source.